Old family letters arrive as scans of every quality in a genealogy app, and some are rejected. The developer notices that record lookups survive a rejection in the main conversation but vanish in a helper agent's.

Claude Managed Agents (beta, header `managed-agents-2026-04-01`) works this way in a session with async tools, where tools run as calls made by the agent's scripts. When the Messages API can't accept an image, a document, a URL, or a file, the thread type decides the result. On the primary thread the error is a stop, a halt of the turn after which scripts usually stay open. On a subagent's thread, the `exhausted` error (a `session.error` with `retry_status` of type `exhausted`) makes the server end the scripts and close their calls, writing each result with `is_error` set to `true`. The app's error handler therefore checks which thread failed before deciding whether lookups are still running.